To match the start of a scheduled run with its result in Claude Managed Agents, compare the run ID in `data.id`. The value on `deployment_run.started` reappears on `deployment_run.succeeded` or `deployment_run.failed` for the same run. A manual run offers nothing to match, because in this beta feature `deployment_run` webhook events come from scheduled runs alone.